**Q: Most of my Anthropic resources use one login, but a few need a different one. Can a single Terraform configuration handle two credentials?**

Yes. Add a second `provider "anthropic"` block for the Anthropic Terraform provider, and give it an `alias` and a `profile`. The alias is the name that resources use to pick the block, and the profile is an `ant` CLI login:

```terraform
provider "anthropic" {
  alias           = "research"
  organization_id = "00000000-0000-0000-0000-000000000000"
  profile         = "research" # ant auth login --profile research
}
```

Log in to that profile with `ant auth login --profile research`. Then set `provider = anthropic.research` on each resource that should use the second credential.